It can look like a typo that the Java line for printing Claude's reply asks for text twice, but the two calls have different receivers and different jobs:

```java
Message message = client.messages().create(params);
for (var block : message.content()) {
    block.text().ifPresent(textBlock -> IO.println(textBlock.text()));
}
```

In the Anthropic Java SDK, the first call is on the content block and is not printed; it leads into `.ifPresent(...)`. The second is on the text block handed to the lambda and yields the words to display. The first is `block.text()`, the second `textBlock.text()`.